**Q: My users just want to type things like "remind me about my doctor's appointment a week from Thursday" in plain English. Can Claude turn that into a real notification, or will it only chat back?**

Claude can produce a real one, provided you give it the right custom tools. The reminder project in Claude Academy's course "Claude with Google Cloud's Vertex AI" uses three: one gets the current date and time, one adds a duration to a date and time, and one sets a reminder. With all three implemented, Claude handles natural language requests about reminders and converts them into actual scheduled notifications. Without the reminder tool, Claude has no mechanism for creating one. The course presents this for Claude generally, not for a particular model version.